**I saw an `attributes` field on federation rules and thought I could use it to pull named values out of OIDC claims. Does it work?**

Not yet. In the Claude API's beta Update Federation Rule endpoint (`POST /v1/organizations/federation_rules/{federation_rule_id}`), the `attributes` body parameter is defined as a map of CEL expressions in the form `{name: expr}` that extract named values from claims. Setting it is meant to replace the rule's expressions, and sending null clears them. The parameter is not yet supported, though, and any non-empty value is rejected with a 400 error. Keep expressions out of `attributes` when you update a rule.